The maker of a crossword-solving companion is tired of maintaining code that scrubs Claude's reasoning from recent turns after every summary. The app uses threshold compaction (beta, Claude Messages API, header `compact-2026-01-12`) and reinserts those turns after the `compaction` block. On models with preserved thinking, old thinking blocks fail the prefix check once a summary replaces the history, which can cause a 400 error.

The API can discard them instead. Set `prefix_mismatch_behavior` to `"drop_block"` in the thinking block binding settings, and send the `thinking-binding-controls-2026-08-01` beta header too.

Check the model before deleting the scrubbing code. On Claude Sonnet 5.5 and Claude Haiku 5.5, the option works only together with `thinking: {"type": "adaptive"}`. If the crossword app runs either model with a different thinking setting, it still has to remove the `thinking` and `redacted_thinking` blocks itself.